On a Monday morning, the support lead at a subscription-box startup finds that the company's automated system reached a decision that looks wrong, and nobody can say how it got there.

This is the situation Anthropic's article "Building AI agents for startups" (November 3, 2025) wants teams to prepare for. It recommends making agent decisions visible: when something goes wrong or a decision seems off, the team needs to trace exactly how the AI agent reached that conclusion. The ability to see inside a system's workings in this way is called observability. Anthropic says it is best built into systems from day one, and warns that retrofitting it into complex agents is painful. For the support lead's team, the point applies to the next agent they design: tracing belongs in the first version.